# One removal request, two organizations

The outcome of removing a Slack channel through the Claude Tag API (beta, Claude Enterprise organizations only) depends partly on the organization that sends the request. The table contrasts an ordinary organization with one under a restricted compliance configuration, such as zero data retention.

| Channel | Ordinary organization | Restricted configuration |
| --- | --- | --- |
| Claude on, by its own or an inherited setting | `400` with `slack_channel_enabled` | Removed |
| Group direct message | `400`, no `error_code` | `400`, no `error_code` |
| Certain owner-managed settings, such as a restricted runner pool | `400`, no `error_code` | `400`, no `error_code` |

**Why the first row differs.** Removal usually needs Claude off. The ordinary organization can meet that requirement by turning Claude off on the channel itself, not on its workspace. The restricted organization has no way to turn Claude off through the API, so its request goes through while Claude is on.

**Why the other rows match.** Both blocks without an `error_code` hold for every organization, with Claude on or off. Their remedies differ. A group direct message should be skipped; the API also refuses settings updates and Bundle attachments for it with `400`, though it allows detaching a Claude Tag Bundle that a person attached. For settings that an organization owner manages in claude.ai, ask an owner to remove the channel there.

**A transient failure.** When the API can't read the settings required to check whether Claude is on, it returns `503` and removes nothing. Send the request again.

Plugins, skills and channel managers on a channel are no obstacle to removal.